**Starting an agent session from the shell with AWS credentials**

With `$AWS_REGION`, `$AWS_ACCESS_KEY_ID`, `$AWS_SECRET_ACCESS_KEY`, `$AWS_SESSION_TOKEN` and `$ANTHROPIC_AWS_WORKSPACE_ID` set, a developer can open a Claude Managed Agents session from a terminal. The region appears twice, in the host and in the signing string. Replace each `...` below with real values. This is the pattern for the beta Create Session endpoint on Claude Platform on AWS.

```bash
curl https://aws-external-anthropic.$AWS_REGION.api.aws/v1/sessions -H 'Content-Type: application/json' -H 'anthropic-version: 2026-10-21' -H 'anthropic-beta: managed-agents-2026-04-01' --aws-sigv4 "aws:amz:$AWS_REGION:aws-external-anthropic" --user "$AWS_ACCESS_KEY_ID:$AWS_SECRET_ACCESS_KEY" -H "x-amz-security-token: $AWS_SESSION_TOKEN" -H "anthropic-workspace-id: $ANTHROPIC_AWS_WORKSPACE_ID" -d '{"agent": "...", "environment_id": "...", "initial_events": [...], "title": "..."}'
```